`AddConversationByFileIdOrDownloadUrl` and `addConversationByRecord` are the two non-deprecated operations for adding a conversation in the Zoom Revenue Accelerator API, as listed in the Zoom plugin's `revenue-accelerator.md` reference. The first adds a conversation by file ID or download URL. The second adds one by meeting record URL or meeting UUID, and its path contains a user ID. Their endpoints, in that order, are:

```
POST /zra/conversations
POST /zra/users/{userId}/conversations
```